**Experiment plan: finding a cheaper advisor setup for a coding agent**

**Subject.** A coding agent on the Claude Messages API, with Claude Sonnet 5.6 as executor and Claude Opus 5.6 as the model it consults through the beta advisor tool (`advisor_20260301`).

**Baseline.** Run uncapped first. Lighter workloads typically yield 1,400 to 1,800 advisor tokens and hard reasoning tasks much more, so Anthropic's hard reasoning benchmark indicates a savings ratio and cannot stand in for our own starting figure.

**Arm A: brevity line.** Add this to the user message, the most effective placement in Anthropic's tests:

```text
(Advisor: please keep your guidance under 80 words. I need a focused starting point, not a comprehensive plan.)
```

The wording addresses the advisor itself because prompts reach it as quoted context, where direct instructions are followed much more reliably than third-person ones. Judge this arm on total cost: Anthropic observed more consults with the line, each shorter, and lower spending overall. Keep the timing guidance from the suggested coding system prompt in place, since that pairing gives the strongest cost-versus-quality tradeoff (a coding-heavy Claude Haiku 4.5 executor may use the alternative Haiku block).

**Arm B: tool-level `max_tokens`.** Log `output_tokens` from each `advisor_message` entry in `usage.iterations` to see the distance from the cap. Count result blocks with `"stop_reason": "max_tokens"`, which appears for any advisor model, even on an `advisor_redacted_result` that holds `encrypted_content`. Those counts decide whether we raise the cap or accept partial guidance.

**Arm C: effort.** Lower effort can reduce how often the executor calls the advisor, so run each level with and without the tool.

**Caching rule.** Switch on `caching` only for conversations expected to reach three or more advisor calls.